**The life of an Access Transparency transparency log, stage by stage**

Each organization enrolled in Access Transparency gets one transparency log (beta), a signed, append-only record read through the Compliance API. Its history runs through five stages.

**1. Creation.** The log comes into being with the first Access Transparency event recorded after enablement. Before that, every log endpoint answers `404`.

**2. An event arrives.** Within 2 business days of an access, its event shows on the Activity Feed. The log receives the event only when it is eligible to be served, so nothing is disclosed ahead of time. The log write comes first and the feed follows, which leaves a short window in which an entry exists with no matching feed event. That window is normal and is not a discrepancy.

**3. A checkpoint covers it.** Growth triggers a new checkpoint, the signed statement that commits to all entries so far. An inclusion proof, showing that one event is in the log, depends on a checkpoint that reaches the event's position. That normally follows very shortly. A premature request gets `404` and should be repeated after a short delay.

**4. Pause and return.** When an organization stops using Access Transparency, no data is removed, and the same endpoints continue to serve the log. Re-enabling does not start a second log; the original one carries on.

**5. The long run.** The Activity Feed keeps activities for 6 years. The log never expires, and it outlasts even the deletion of the organization, because a removed entry is exactly what the log exists to expose. Each event's leaf fields, the fields serialized into its log entry, stay in the entry bundles for as long as the log does. Anthropic deletes no entries, and the read-only endpoints give customers no means to delete or amend one.